Marta maintains an MCP server for a warehouse system and wants agents to hear when stock runs low. Her plan is to invent a few custom JSON-RPC methods and group them under a tidy prefix that describes things happening upstream.

Two prefixes are already taken. SEP-3415, the Model Context Protocol Events extension proposal (created 2026-10-05, status Final), reserves the `events/` method prefix and the `notifications/events/` notification prefix for that extension. Methods such as `events/list`, `events/poll`, `events/stream`, `events/subscribe` and `events/unsubscribe` live there, as does the notification `notifications/events/list_changed`.

Marta has two clean options. She can implement the opt-in Events extension and publish a low-stock event type through `events/list`, or she can name her private methods outside both prefixes. The SEP records the design as accepted, and the current MCP specification holds the authoritative requirements.